A design lecturer grading student websites keeps meeting the same few looks and wants a reference for what generated pages tend to resemble.

Anthropic's frontend-design skill, in the claude-plugins-official repository, says AI-generated design "right now" clusters around five traits. Three of them are overall visual looks:

1. A warm cream background (near #F4F1EA) with a high-contrast serif display and a terracotta or warm-clay accent, often near #D97757. That color is Anthropic's own Claude-interaction accent, so on a user's brief it reads as a tell.
2. A near-black background with a single bright acid-green or vermilion accent.
3. A broadsheet-style layout with hairline rules, zero border-radius and dense newspaper-like columns.

The skill lists them for calibration. It adds that each is legitimate for some briefs, but that they are defaults rather than choices and appear regardless of subject.